`anthropic-sdk-go`, the Anthropic Go SDK, gives applications written in Go convenient access to the Claude API. Its language requirement is Go 1.25 or later, so Go 1.25 itself qualifies, as does any newer release. With a qualifying Go version in place, the library is installed with `go get`:

```bash
go get github.com/anthropics/anthropic-sdk-go/v2
```